**Q: My prompt contains an entire book, but `usage.input_tokens` says 16. Did the Claude API drop my text?**

If you marked the book with `cache_control` and the call hit the prompt cache, the text was counted in a different field. Tokens read from the cache appear under `cache_read_input_tokens`, not `input_tokens`.

The Claude Cookbook prompt caching tutorial (August 14, 2024) showed this with `claude-sonnet-4-5` and Pride and Prejudice. Its cache-hit call reported 16 input tokens, 8 output tokens and 187,347 cache read tokens, and the model still answered with the correct title. In the Python SDK, check the field like this:

```python
print(response.usage.input_tokens)
print(getattr(response.usage, "cache_read_input_tokens", 0))
```